When a developer creates a Managed Agents agent through the Claude API, the reply describes that agent. It identifies the agent (`id`, `name`, `description`), shows its configuration (`system`, `model`, `tools`, `skills`, `mcp_servers`, `multiagent`, `execution_identity`), and carries `metadata` plus the timestamps `created_at` and `archived_at`. This object is called `BetaManagedAgentsAgent`, and its `type` is `"agent"`. The call that produces it is Create Agent, `POST /v1/agents`, a beta endpoint that requires the value `managed-agents-2026-04-01` in the `anthropic-beta` header.